Someone writing a mock-interview app wants the last two questions and answers preserved after a summary. They slice two messages off the end of the history and find just one exchange saved.

The count is off because turns and messages differ. Keep-tail compaction, a Claude API beta (header `compact-2026-09-04`, select models), summarizes older turns and resends recent ones verbatim. In Anthropic's example loop for it, a turn is one `user` message plus the `assistant` reply to it. Keeping two turns therefore means splitting four messages from the end:

```python
KEEP_TURNS = 2
split = -2 * KEEP_TURNS  # -4
older, recent = history[:split], history[split:]
```

This Python split runs right after an assistant reply is appended, so `recent` starts with a `user` message. The `older` list goes into the compaction request, and `recent` follows the returned summary block.